**Q: I'm new to retrieval evals. In the Claude Cookbook contextual retrieval notebook, is each query simply a pass or a fail?**

Partial credit is possible. The reranking evaluation in "Enhancing RAG with contextual retrieval" (September 13, 2024) gives each query golden chunks, the passages that retrieval should find. A golden chunk counts as found when its stripped text exactly equals the stripped `original_content` of a chunk in the top `k` reranked results. The query's score is the fraction found:

```python
chunks_found = 0
for golden_content in golden_contents:
    for doc in retrieved_docs[:k]:
        retrieved_content = doc["chunk"]["original_content"].strip()
        if retrieved_content == golden_content:
            chunks_found += 1
            break
query_score = chunks_found / len(golden_contents)
total_score += query_score
```

After all queries have run, the Python code computes `average_score = total_score / total_queries`, and Pass@k is `average_score * 100`. Finding one of two golden chunks scores 0.5.